A retired engineer who solves competition problems for pleasure posts a proof to his reading group. It breaks into five branches, and a friend replies, "Why five, and which one matters?" That complaint matches an entry in the math-olympiad skill's presentation guide, kept in Anthropic's claude-plugins-official GitHub repository. The guide describes "unlabeled case splits" with the example of five cases and no indication of why there are five or what distinguishes them. Its fix has two parts: name the cases, and say upfront which one carries the content. The engineer would give each branch a descriptive name showing what sets it apart, then tell readers before the first branch which case holds the real work.